**Q: Least privilege with the Anthropic Terraform provider: what's recommended, and what if I must use an org-level credential?**

The provider's docs recommend workload identity federation or a key scoped to one workspace.

When you use an organization-level credential, they ask for three practices. Pin the version of every module, commit the `.terraform.lock.hcl` file, and review changes to both the module versions and the lock file. The docs separately warn that provisioners, `external` data sources, and other providers can read the Anthropic credentials in your environment and in `~/.config/anthropic`, and they say to run only configurations and modules that you trust.